**Q: A colleague at a partner company sent me a Claude Code conversation and continuing it gives a 403. Would switching models get around it?**

Changing the model isn't the remedy. In Claude Code and the Claude Agent SDK, continuing a conversation from another organization can cause a 403 error on any model.

What the conversation needs is a credential from the organization it came from. If you have access there, unset any key or token belonging to a different organization, which can override your other credentials, and then authenticate with the originating organization. If you can't access that organization, start a new conversation.